**Q: PreToolUse vs PostToolUse. Which one for what?**

Both are hook events in Claude Code, meaning moments at which Claude Code runs a command you configured in `settings.json`. They differ in timing.

`PreToolUse` fires before a tool call. Since the tool hasn't executed yet, this is the event to choose for blocking dangerous operations, such as a change to production files.

`PostToolUse` fires once a tool call has completed. It fits work that follows an action, and the two typical jobs are auto-formatting and logging. Running a formatter after Claude edits a file is the standard example.

If the goal is to prevent an action, pick `PreToolUse`. If the goal is to tidy up or record an action that has happened, pick `PostToolUse`.